**Worked example: quoting five rooftop units with proposal-builder**

The proposal-builder skill in Anthropic's small-business plugin has Claude price a job in three steps: find comparable past jobs, build from a comparable with the arithmetic stated, and check against the owner's rate card if there is one. The skill's pricing method illustrates this with a rooftop-unit job.

*Finding and building.* The comparable, a similar job the owner has already priced, yields a per-unit figure. Claude multiplies it by the new quantity and adds an allowance for what differs:

```
Comparable: Fairmount Commercial, Mar 2026 — 4 rooftop units, same scope.
            USD 14,200 total, USD 3,550 per unit.

This job:   5 units, one on a lower roof with harder access.
            5 x USD 3,550 = USD 17,750
            + USD 900 access allowance for the lower roof unit
            = USD 18,650
```

With the working laid out, the owner either agrees or changes one number.

*Checking.* Should USD 18,650 land more than about 15% away from the owner's rate card, Claude is to say so and explain which price it used and why. Left unmentioned, such a gap is how a shop ends up with two different prices in the market.

*Presenting.* The customer sees the total divided into lines that they recognize as decisions, stopping well short of itemizing fasteners:

```
  Equipment — 5 rooftop units, installed          USD 14,800
  Electrical and controls                          USD 2,100
  Roof access allowance, lower unit                  USD 900
  Permit and inspection                              USD 850
                                                  ---
  Total                                            USD 18,650
```

These four lines open a conversation about scope, since the customer can cut the access allowance or supply their own permit. One number would draw one objection, and a split into materials and labor would leave only "too expensive" as a reply.